**Q: Our Claude Desktop devices are all on the Enterprise Admin Console now, yet people can still pick the old setup. I turned on "Require this organization in Claude Desktop" and thought that would hide it.**

That setting doesn't remove the managed profile from the **Which organization do you want to work in?** question. The old setup stays reachable because of the keys left in the profile. While the profile's inference provider and bootstrap keys stay, users can go back to the profile's configuration from the account menu or the sign-in screen.

After the move, remove the inference provider and bootstrap keys from the managed profile, which is the macOS configuration profile, Windows registry policy, or Linux `/etc/claude-desktop/managed-settings.json` file. Keep any network proxy keys in the profile, because the console can't set those.